Gabriela, a QA engineer, copied what she thought was a ticket title from another tool and pasted it as the new name for her Claude Code session. She got this back:

```
That name is empty once invisible characters are removed. Usage: /rename <name>
```

The `/rename` command cleans up the name it receives. Claude Code replaces control characters and most invisible characters with spaces, and when that leaves the name empty it shows the message above. Her clipboard had held nothing visible, so she typed the name by hand:

```
/rename checkout-regression
```

Length is limited as well: Claude Code caps a session name at 200 characters. Had Gabriela pasted a whole ticket description, it would have run into that cap.